A pharmacist joining a research group has four lookups on her list: the original product behind a planned generic, a biosimilar, the label of an approved medicine, and a drug code. She isn't sure which FDA site answers which.

Anthropic's clinical-trial-protocol skill, in the anthropics/healthcare GitHub repository, lists FDA drug and biologics databases by use, and each of her lookups has a match. The Orange Book is for finding the Reference Listed Drug (RLD) for generics. The Purple Book, at https://purplebooksearch.fda.gov/, covers biologics and biosimilars. Drugs@FDA holds approved drugs, labels and reviews. The NDC Directory is for drug codes.

These entries sit in the resource table of Step 2.2, the drug/biologics regulatory research step, which gives Claude each resource's link and the situation in which to use it.